**An open tool call keeps its turn's thinking**

An open tool call is one where Claude has issued a `tool_use` block and the round isn't finished. On Claude API models with preserved thinking, send back the thinking from that turn for as long as the call is open. This holds even if your application is leaving out other thinking, such as the oldest blocks in the conversation. Claude then finishes the round with the reasoning behind the call available to it.